**Briefing: 1Password sign-ins for Claude's browser tasks**

*What was announced.* On July 16, 2026, Anthropic published a changelog entry titled "Approve 1Password sign-ins for Claude's browser tasks." It describes a beta integration on Mac that lets Claude use logins stored in 1Password to complete browser tasks that require a sign-in. Claude does this without seeing the password.

*The problem it addresses.* A browser task is work that Claude carries out in a web browser. Some of these tasks lead to a login screen, where the work can stall. The 1Password integration lets Claude sign in with the user's own 1Password logins in the course of the task, so that a login screen does not hold it up.

*How credentials are handled.* According to Anthropic, 1Password itself fills the credential, whether that is a login or a one-time code, and it does so outside Claude's view. The access is also limited in time: it lasts for the task and ends when the task ends.

*Where it is available.* As announced, the integration is in beta under these conditions:

- Application: Claude Desktop
- Operating system: macOS
- Used with: Claude in Chrome
- Plans: Pro, Max, Team and Enterprise